Claude Fable and Claude Mythos, in versions 5.2, 5.1 and 5, belong to the always-on thinking group of the Claude API. Their IDs are `claude-fable-5-2`, `claude-fable-5-1`, `claude-fable-5`, `claude-mythos-5-2`, `claude-mythos-5-1` and `claude-mythos-5`. All six run adaptive thinking, the mode where the model determines when and how much to think, and a request cannot turn that mode off. Depth can still be steered through `effort` in `output_config`.